Anthropic's Claude for Financial Advisors plugin has no tool that deletes a portfolio saved to a connected system, so the advisor needs each one's name to find it later. A review's chat reply therefore lists, without being asked, what was created: one saved portfolio, plus a second only if the advisor requested the comparison. The lines use the advisor's language, one per portfolio, mention only writes that took place, and never turn into a question about whether the save was alright. The portfolio-rebalance-review skill places this report right before its closing directions and export question.